**Q: What's an "MTok"? I'm from the finance side and trying to read Claude API prices.**

MTok stands for million tokens, so a rate of $5 / MTok charges $5 for every million tokens. Input and output have separate rates. Base prices for the four latest models, cheapest first:

| Model | Input / MTok | Output / MTok |
| :--- | :--- | :--- |
| Claude Haiku 5.5 | From $0.10 | From $0.50 |
| Claude Sonnet 5.6 | $2 | $10 |
| Claude Opus 5.6 | $4 | $20 |
| Claude Fable 5.2 | $8 | $40 |

As a worked example, 3 million input tokens and 1 million output tokens on Claude Opus 5.6 come to $12 plus $20, or $32 at base rates. The Claude Haiku 5.5 figures are starting prices, hence "from."